`sandbox.network.deniedDomains`, the Claude Code list of domains blocked for sandboxed commands' outbound traffic, is merged from every settings source the session loads. The merge continues even when `sandbox.network.allowManagedDomainsOnly` is set. That managed key locks the allowlist to managed entries, but it doesn't limit where denied domains come from.